**Q: Every Claude Pro and Max subscriber got the redesigned projects on launch day, right?**

No. When the beta opened on September 17, 2026, redesigned Claude projects went only to select Claude Pro and Max subscribers. Anthropic set two conditions for that first group: the subscriber uses cloud sessions in Claude Code, and the subscriber has no existing projects on the web or desktop. Someone who already had a project on the web or desktop was therefore outside the launch group. Pro or Max subscribers who didn't have access yet could join a waitlist.